Halfway through a Claude chat, Samuel, a pharmacologist, realizes that the step-by-step plan he requested is less useful than concrete things to try. He still wants higher-quality work, and he assumes he must start over. He can stay in the same conversation and give Claude a new goal while his own goal remains unchanged, refining the request as his view of what helps develops. AI Fluency for Scientists (beta) from Claude Academy uses this prompt:

```
Actually, your goal is to give me a list of five experiments I can try to use AI to improve the quality of my work, with a clear hypothesis for each.

Base them on what I want from AI: [what you want AI to help with, and what you will keep]
```

Samuel fills in the bracket with his own division of labor.